**Do I need `--allow-tools` for everything in a Claude Code plugin eval, even reading files?**

No. `claude plugin eval` pre-approves two groups without any grant. The first is the read-only tools a case names in its `allowed_tools` field, drawn from `Read`, `Glob`, `Grep`, `Skill`, `Agent`, `TodoWrite`, and the task tools `TaskCreate`, `TaskGet`, `TaskList`, `TaskUpdate`, and `TaskStop`. The second is mocked MCP tools, meaning tools answered from a Markdown mock file instead of the real server.

`Bash`, `Write`, `Edit`, `WebFetch`, and `WebSearch` still need `--allow-tools`. Also, listing `Read`, `Glob`, or `Grep` by itself doesn't pre-approve every path on your machine.